**Troubleshooting reference: Zoom OAuth error codes**

The Zoom plugin in Anthropic's knowledge-work-plugins repository includes a REST API authentication guide that identifies four common Zoom OAuth errors, each with a cause and a solution.

| Error | What caused it | What to do |
|---|---|---|
| `invalid_grant` | The authorization code has expired or was already used | Restart the OAuth flow |
| `invalid_client` | The credentials are wrong | Check the client ID and secret |
| `invalid_scope` | An unauthorized scope was requested | Request only approved scopes |
| `access_denied` | The user denied permission | Handle it gracefully |

The authorization code is the value Zoom sends to an app's callback URL after a user grants permission, and the app exchanges it for an access token. A scope is a named permission, such as `meeting:read`.

Two of these errors point at the app's own setup. With `invalid_client` the developer rechecks the client ID and client secret, and with `invalid_scope` the developer limits the request to scopes that have been approved. An `access_denied` error reflects the user's choice to refuse permission.

The code `invalid_grant` has a second meaning that depends on when it appears. If it comes back while the app is refreshing a token, the guide attributes it to a refresh token that has expired or been revoked. The guide detects this case with `error.response?.data?.error === 'invalid_grant'` and responds by calling `redirectToOAuth()`, because the user needs to re-authorize. Whether a stale code or a dead refresh token produced the error, the remedy sends the user through the OAuth flow again.